**Q: We're moving our app to a newer Claude model and plan to retune our prompts against our existing eval. Is this just normal hill-climbing, or is there something extra?**

The loop is the same, with one addition. Hill-climbing still means running a fixed eval, reading the failures, changing something and rerunning. When the reason is a model migration (moving to a newer Claude model and tuning prompts for it), the changes you propose also need to account for the new model's breaking changes and behavioral shifts.

In the `/claude-api hillclimb` flow, this is handled by reading the model migration guidance alongside the hill-climbing steps. If you are iterating by hand, learn the target model's breaking changes and behavioral shifts before choosing your edits.